**Manual edits that get overwritten in the Anthropic Python SDK repository**

Some hand edits in anthropic-sdk-python do not last, because automation rewrites the file afterwards. Each release pull request brings fresh versions of `CHANGELOG.md`, `.release-please-manifest.json` and `src/anthropic/_version.py`, and a manual change there is either overwritten or ends in a conflict. The tool that writes them is release-please. Separately, a push from the code generator rewrites two other paths, where changes tend to conflict, which is why the repository's CLAUDE.md advises leaving `.github/workflows` and `.stats.yml` unedited.